# MCP tools with no policy entry in Claude Desktop on 3P

An administrator of Claude Desktop on 3P lists MCP servers under `managedMcpServers`, and each entry can carry a `toolPolicy` that sets tools to `"allow"`, `"ask"`, or `"blocked"`. A tool that the policy doesn't cover stays under the user's control.

**The default prompt.** Outside Auto mode (where a safety classifier reviews calls) and bypass permissions mode (also called **Skip all approvals**), the user is prompted and has up to three choices:

- approve once
- approve for the rest of the task, which is offered for tools that can modify data
- grant a standing approval, unless `mcpPersistentAlwaysAllowEnabled` is `false`

**Exceptions.** Built-in connectors apply default policies to some tools, and the built-in web search runs without a prompt in the Claude tab. From version 20.3155.0, some read-only tools also run unprompted in that tab's tasks, chats, and scheduled tasks. Such a tool must have no policy entry, be marked read-only by its server, and belong to a recognized Microsoft 365, Google, or other vendor server.

**User tightening.** In 20.12914.0 or later, where Auto mode is available, a user can set a tool to **Always ask** on the server's page. Claude then asks before each call, including in Auto mode and bypass permissions mode. A scheduled run waits for the user unless the tool was allowed for that task.

**Administrator tightening.** Setting `mcpWriteToolsAlwaysAllowEnabled` to `false` (19.9903.0 or later) ends standing approvals in the Claude tab for tools not marked read-only, though approval for the rest of a task remains. Scheduled-task runs, tools set to `"allow"`, and local Code sessions are outside its reach, except that from 20.12914.0 it covers the built-in Microsoft 365 connector's write tools in local Code sessions. Auto mode gains no prompt from it, and the classifier still decides.